A long tool description or a large schema makes a Claude API request bigger, because tool names, descriptions and schemas are sent as tokens in the `tools` parameter. Tool definitions are only one of the contributors. The `tool_result` content blocks included in requests add tokens too, and so do the `tool_use` content blocks found in both requests and responses. Together these are the additional tokens that come from tool use.